**Q: Passed a garbled session ID to the Compliance API and got 400. Expected 404. Why?**

A malformed session ID is treated as a bad request, not as a missing resource. The required form depends on the kind of session:

- Local sessions, which run on users' machines, need a well-formed `clls_` identifier.
- Remote sessions, which run in the cloud, need a well-formed `cse_` identifier.

An ID that fails this requirement yields 400 Bad Request, so fix the request before resending it. The 404 `not_found_error` responses, `Local session not found.` and `Remote session not found.`, are what you get when a well-formed ID doesn't match a session or transcript that is readable through the Compliance API.